**"Sealed Safety Data": what's inside it, and what does "sealed" mean in practice?**

Sealed Safety Data is what Enterprise Frontier Safeguards (EFS), a beta Zero Data Retention offering for Claude's most capable models, writes to customer-owned storage. It has three parts: the prompts, the responses, and the model reasoning. All of it is encrypted in Anthropic's format. In practice, sealed means that your team cannot read it. This holds even though the bucket belongs to you and lives in your own cloud account. Owning the bucket decides where the data is kept, and it does not make the contents readable to your engineers or administrators.